**A conversation at the whiteboard: cheaper product descriptions with Claude and Go**

Two engineers are planning a Go service that writes descriptions for a catalog of products.

*Priya:* Nobody reads these until tomorrow. Do we have to pay full price for each Messages API call?

*Tom:* No. Claude's Message Batches API, at `POST /v1/messages/batches`, processes the same kind of requests asynchronously for 50% of the standard price. Most batches finish inside 1 hour, and the upper limit is 24 hours.

*Priya:* How much code is that?

*Tom:* Three methods, all on `client.Messages.Batches`. `New` submits the batch, `Get` checks on it, and `ResultsStreaming` reads the output after processing ends.

*Priya:* How do we know it ended?

*Tom:* We compare `ProcessingStatus` with `anthropic.MessageBatchProcessingStatusEnded`. If they differ, we log the number of requests still processing, wait a minute and fetch again:

```go
for {
    batch, err = client.Messages.Batches.Get(ctx, batch.ID, anthropic.MessageBatchGetParams{})
    if err != nil {
        log.Fatal(err)
    }
    if batch.ProcessingStatus == anthropic.MessageBatchProcessingStatusEnded {
        break
    }
    fmt.Println("processing:", batch.RequestCounts.Processing)
    time.Sleep(60 * time.Second)
}
```

*Priya:* Then the first result belongs to the first product, the second to the second?

*Tom:* That would be a bug. Results can arrive in any order. Every `anthropic.MessageBatchNewParamsRequest` has a `CustomID` field that we fill in, for example with `"request-1"` or the product's SKU. The label comes back as `result.CustomID`, and we use it to find the product that a description belongs to.